An IDE plugin that Tomás maintains downloads every instruction file from every connected server at launch, just to build a menu of available workflows.

SEP-2640, the Skills Extension for the Model Context Protocol (MCP; created 2026-04-23, status Final), sketches a different design in its non-normative host guidelines. A skill is a directory holding at least a `SKILL.md` file. The host application assembles one internal skill registry at startup and again whenever connections change. It draws on filesystem skill directories and on the `skills/list` results of each connected MCP server that declares the `io.modelcontextprotocol/skills` extension.

Building that registry reads the listing and nothing more. The host MUST NOT fetch `SKILL.md` or any supporting file at this stage, since each listing entry's `frontmatter` already carries everything the registry needs. Tomás should delete the launch-time downloads and fill his menu from the listing entries.